A data migration agent is getting close to the spending cap that Amara set when she started it, and the job is only half done. She would rather adjust the cap than restart the work.

Claude Managed Agents (beta) handles this through the `budget` parameter of Update Session, `POST /v1/sessions/{session_id}`. The budget is the session's enforced spend ceiling. Sending an object replaces the budget of a session that was created with one, sending `null` removes it, and omitting the field preserves it. The change is allowed in any non-terminated session status. Budget amounts are in cents, so "500" is $5.

Removing the ceiling looks like this:

```json
{
  "budget": null
}
```

Amara should prefer a replacement if she still wants a limit, because a removed budget cannot be re-added.